**Different rules for different tools on one remote server**

Nadia's internal assistant attaches a remote inventory server to a session. The server offers a harmless lookup tool and a tool that deletes records. She currently keeps a separate list of permitted tool names and updates it by hand whenever she changes servers.

The Claude Agent SDK for TypeScript lets those rules travel with the server entry. The `mcp_set_servers` control request sets the session's MCP (Model Context Protocol) servers. Version 0.2.111 allowed server entries in that request to carry per-tool `permission_policy` values, which are applied to the session's allow/deny rules.

The change was described for remote entries, meaning http and sse servers. Nadia's inventory server is remote, so she can attach a `permission_policy` value to each tool in its entry and treat the lookup tool and the deletion tool differently.